`zva:write:km_kbs` is a classic Zoom OAuth scope in the ZoomVirtualAgent category, where ZVA stands for Zoom Virtual Agent. The classic scopes reference in the Zoom plugin (`partner-built/zoom-plugin` in Anthropic's knowledge-work-plugins repository) describes it as "View and manage your knowledge bases and articles". Four APIs are associated with it: Create sync request, Create article, Update article and Delete article. The read calls Get article, Get articles and Get sync appear under a separate scope, `zva:read:km_kbs`.